**We'd love for Claude to follow some shared guidance across our whole district, things like using our names for grade bands. Do I have to email several hundred teachers and ask each one to paste in the same text? We're on the district version of Claude for Teachers.**

You don't need to send that email. An admin of a Claude for Teachers school or district organization can set organization-wide instructions, meaning instructions defined at the level of the whole organization, from Organization settings. Your preferred names for grade bands are the kind of shared guidance you could write there. The control belongs to the standard Claude Enterprise admin set that comes with the free organization, next to the default model setting, roles, connector choices, and usage tracking. For the full set of admin articles, see the Admin management collection in the Claude Help Center.